ListEvents and SendEvents share one path in the Claude Managed Agents beta, and the HTTP method picks between them:

```
GET  /v1/sessions/{session_id}/events    ListEvents
POST /v1/sessions/{session_id}/events    SendEvents
```

ListEvents returns the session's events page by page. SendEvents goes the other way and delivers events to the session, for example a user message or a tool result. In the Python and TypeScript SDKs the two are `client.beta.sessions.events.list` and `client.beta.sessions.events.send`; in Go they are `client.Beta.Sessions.Events.List` and `client.Beta.Sessions.Events.Send`.